**What a restart does to MCP event delivery**

A server restart wipes the in-memory buffer of an emit-only event type along with its cursors, so such events are delivered at most once across restarts. The outcome is better when a durable upstream backs the cursor (the opaque resume position) and the client replays from the last one it knows after reconnecting or restarting. In that case the MCP Events extension, SEP-3415, created 2026-10-05, delivers at least once over poll, push and webhook alike. Processing each event exactly once takes one more step in application code: deduplication by `eventId`.